The output of `ant auth status` covers four things about the Claude Platform `ant` CLI: the credential source it selected, the active profile, the workspace to which the active token is scoped, and the configuration directory paths. The credential source is an API key environment variable, OAuth sign-in, federation, Google Cloud, or a profile. Reach for it when diagnosing a wrong credential or workspace. The first lines can look like this:

```text
Active profile:  default
Config dir:      ~/.config/anthropic
Profile config:  ~/.config/anthropic/configs/default.json
Credentials:     ~/.config/anthropic/credentials/default.json
```